Content ordering outranks marker placement in Claude API prompt caching. When stable material precedes volatile material in the rendered prompt, most caching works for free. When the order is wrong, no number of `cache_control` markers helps, because each marker's cache key includes all the bytes before it, and a changing value among those bytes invalidates the breakpoint.